# Before and after: where results landed and what skills were called

Three changes in the Claude Code 2.1.269 release (September 11, 2026) altered what users saw in GitHub-style pull requests, in Slack and in cloud sessions.

| Area | Before 2.1.269 | As of 2.1.269 |
|---|---|---|
| `/ultrareview --post` | Started a second cloud session to post the PR comment | Posted the comment directly and printed its link |
| Claude Tag scheduled routines in Slack channels | Always posted a new top-level channel message | Could reply in an existing thread |
| Skills synced from claude.ai in cloud sessions | Not yet named to match Claude Desktop | Named `anthropic-skills:<name>` |

**Review comments.** With the `--post` flag, Claude Code's `/ultrareview` command puts its findings on a pull request (PR) as a comment. After the change, the comment went up as the findings arrived. Someone looking for the result could follow the printed comment link, and no extra cloud session was started for posting.

**Routine output.** A scheduled routine in Claude Tag runs in a Slack channel. Once runs were able to answer inside a thread that already existed, a recurring update no longer had to open a fresh top-level message each time.

**Skill names.** The `anthropic-skills:` prefix was applied in cloud sessions to skills that sync from claude.ai, which brought the naming in line with Claude Desktop. For a hypothetical synced skill called `release-notes`, the full name became:

```
anthropic-skills:release-notes
```

The short form `release-notes` kept working on one condition: nothing else was using that name.